**Q: New to tool use here. When Claude asks for three tools at once, how does it know which of my answers belongs to which request?**

By id. In the Messages API, each tool call arrives as a `tool_use` block with its own `id`, such as `toolu_01`. You send the result back in a `tool_result` block, and its `tool_use_id` field holds the id of the call it answers. In Python, with `call` as one `tool_use` block:

```python
result = {"type": "tool_result", "tool_use_id": call.id}
```

Then put the tool's output in `result["content"]`. Build one such block for every tool call in the response and send them together in the next user message.